**Decision guide: which RAG metric answers which question**

The Claude Cookbook guide "Retrieval augmented generation" (RAG), published July 2, 2024, splits evaluation between two Python functions. `evaluate_retrieval` covers the fetching of chunks by itself, and `evaluate_end_to_end` covers the correctness of the final answer. The choice of metric follows from what is in doubt.

**Are too many fetched chunks irrelevant?** Read precision. For each query it is the number of true positives (retrieved links that are correct) over `len(retrieved_links)`, or 0 when nothing was retrieved.

**Are needed chunks being missed?** Read recall, the same count over `len(correct_links)`, or 0 when that set is empty.

**Is a single retrieval number wanted?** Read F1, which the function derives once from average precision and average recall. No per-query F1 is produced.

**Does the right chunk appear near the top?** Read Mean Reciprocal Rank. For one query, `calculate_mrr(retrieved_links, correct_links)` counts positions from 1 and returns `1 / i` for the first correct link, so a first hit in third place scores 1/3. It returns 0 when no retrieved link is correct.

**Is the user's answer right?** Run `evaluate_end_to_end(answer_query_function, db, eval_data)`. Each answer from `answer_query_function(query, db)` goes to Claude Sonnet 5.5 as judge, along with the question and `item["correct_answer"]`. The judge is told to grade on substance: rewording is acceptable, while an omitted critical fact or a direct contradiction fails. The outputs are accuracy over all questions and a per-question true/false list. This full run consumes tokens and may meet rate limits, depending on the usage tier.